**Q: When are stop sequences on the Claude API worth using?**

Two situations suit them. A stop sequence is a string that you register on a request so that generation halts when it appears in the output.

The first situation is when you know exactly what the tail of a valid response looks like. You register that ending, and generation stops there.

The second is catching and preventing runaway errors. A claims agent that receives a corrupted record, for example, can be instructed to emit a marker such as `<CANNOT_REVIEW>`. With that marker registered as a stop sequence, the response ends right there.

For making ordinary responses shorter, the tool is the prompt: specify the exact output shape, ideally with an example.